**Claude Code waited and then failed with "AWS default-chain credential resolve timed out." Is Amazon Bedrock down?**

This error says nothing about Bedrock's health, because your request never got there. The AWS default credential provider chain failed to produce credentials within 60 seconds, so Claude Code stopped resolving them and failed the request:

```text
API Error: Could not load AWS credentials · AWS default-chain credential resolve timed out. Check or refresh your AWS credentials and try again.
```

The problem lies in local credential resolution. That holds whichever AWS route you use: nothing was sent to Amazon Bedrock, Claude Platform on AWS, or the Mantle endpoint. The timeout is one of the causes grouped under `Could not load AWS credentials`.